Quarter end is close, and a procurement analyst has to report how much the company used its document review service and what the billing looks like. The company uses Kolena, whose connector for Claude turns repeated document review into Agents. Alongside its workflow tools, the Kolena connector lists four tools for accounts and usage:

```
kolena_list_accounts
kolena_list_workspaces
kolena_get_billing_summary
kolena_list_usage_records
```

For the billing question, the matching tool is `kolena_get_billing_summary`. For the usage question it is `kolena_list_usage_records`. The other two, `kolena_list_accounts` and `kolena_list_workspaces`, list accounts and workspaces. Three of the four are list tools and one is a get tool; Kolena's Claude marketplace listing shows no create or update tool for accounts, workspaces, billing or usage.